**What do I configure to wait 25 minutes for a non-streaming reply?**

*I figure `option.WithRequestTimeout(25*time.Minute)` in the Anthropic Go SDK covers it. Anything else?*

One more option is needed. Setting a request timeout doesn't change the SDK's default HTTP client, which still waits at most 10 minutes for the response headers from the Claude API. To wait beyond that, also supply your own client, such as `&http.Client{}`, through `option.WithHTTPClient()`:

```go
client := anthropic.NewClient(
	option.WithRequestTimeout(25*time.Minute),
	option.WithHTTPClient(&http.Client{}),
)
```

Keep in mind that some networks drop idle connections, so a long non-streaming wait can still fail without a response. For requests that run this long, consider streaming with `client.Messages.NewStreaming()` instead.